# Data model: storing Plugins API records in an internal catalog

An internal catalog can mirror what `GET /v1/organizations/plugins` returns for a Claude Enterprise organization. The response holds plugins in `data` and a `page_`-prefixed token in `next_page`. The table maps fields using values from a sample plugin, `sales-toolkit`.

| Field | Sample value | Catalog handling |
| --- | --- | --- |
| `owner` | `{"type": "organization"}` | Store the type. |
| `marketplace_id` | `marketplace_01Lp8uM5qS1yG6tV3aW4kQ7r` | Reference column. |
| `created_by` | `{"type": "api_actor", "api_key_id": "apikey_01Nq9vN6rT2zH7uW4bX5mR8s"}` | Keep both parts. |
| `organization_installation_preference` | `"available"` | Text. |
| `organization_installation_preference_inherited` | `true` | Boolean. |
| `content_scan` | `{"status": "completed", "assessment": "pass", "reason": null}` | Allow a null reason. |
| `reach` | `"remote"` | Text. |
| `components` | one `skill`, one `mcp_server` | Child rows with a nullable `description`. |

**Two version columns.** A single "current version" column loses information. `latest_version_id` and `served_version_id` both hold `pluginver_` IDs, and they can differ. The sample plugin has `served_version_pinned: true`: it is pinned to an earlier version, so the newer one is stored without being served. Keep all three fields.

**The sync key does more than list.** Whether it holds `read:plugins`, `read:org_audit` or `read:compliance_org_data`, it can download the files of plugins in members' personal marketplaces, even files that are not visible in claude.ai's admin settings. A key with either of the last two scopes that is bound to the parent organization can do so in any organization under that parent with access to the API, by passing `organization_id`. The catalog should not count on the Compliance API Activity Feed for a full download history, because the feed can record these downloads but does not guarantee a record.